Open questions are the items that Tribe AI's Brand Voice plugin for Claude Cowork surfaces for team discussion when it meets ambiguity it can't resolve, such as conflicting documents or missing guidelines. Among the plugin's key design decisions, its README says that open questions are "a feature, not a failure." It adds that every ambiguity includes a recommendation.